**Claude API skill: what `hillclimb` does before it spends**

The Claude API skill includes a command named `hillclimb` that looks for a cheaper or better configuration of a Claude workload. It does so by trying changes, such as a different effort level, a different model or an edited prompt, and measuring each against an evaluation set. Its opening sequence is fixed: it asks four questions, presents a plan and waits for approval. Until that approval arrives, `hillclimb` spends nothing on the search.